**Q: The cookbook's SRE agent can write to config files. What checks a change before it lands?**

PreToolUse hooks do. In the Site Reliability Agent, recipe 03 of the Claude Agent SDK cookbook in anthropics/claude-cookbooks, the incident response agent has read-write remediation abilities: it can edit configuration files, restart Docker services and verify its fixes. The recipe pairs those abilities with safety hooks of the PreToolUse type, which validate write operations. The checks it lists are pool size ranges and config sanity checks. The notebook is `03_The_site_reliability_agent.ipynb`, with companion code in `site_reliability_agent/`.